**Why a misspelled manifest key in a Claude Code plugin may go unnoticed**

A Claude Code plugin can load normally even though one of the outermost keys in its `plugin.json` manifest is misspelled or unknown. The key is removed and has no effect. To find such keys, run `claude plugin validate` on the plugin directory, which gives one warning for each of them. This strip-and-warn handling is the rule for unrecognized top-level fields, and it differs from the strict objects (`userConfig` options, `channels` entries, `lspServers` configs, `monitors` entries), where unknown keys are rejected.